**Can Anthropic read the transcripts it writes to our Enterprise Frontier Safeguards bucket through the transcripts role? What about editing our review responses?**

Neither is allowed by those roles. In an Enterprise Frontier Safeguards (EFS) S3 bucket setup, the transcripts role writes, lists and permanently deletes under `transcripts/`, but it cannot read a transcript. The review role cannot read a transcript either, and it cannot write, change or delete your responses, though it does read and list them.

These are two of seven IAM roles: ingest, read, maintenance, media-erasure, verify, transcripts and review. Every setup includes all seven whether they're used or not, so that deciding later to keep something else in the bucket needs no update to the setup.